Porting a plugin-access script for a Claude Enterprise organization from one SDK to another means adjusting field names. The value that sets who can use an organization-owned plugin is written `InstallationPreference` in Go and C#, but `installationPreference` in PHP and Java. The flag for inheriting the marketplace default follows the same pattern: `OrganizationInstallationPreferenceInherited` for Go and C#, `organizationInstallationPreferenceInherited` for PHP and Java. In the Plugins API itself, these are `installation_preference` and `organization_installation_preference_inherited`.